**What an App Attest token can do**

*Does the token Anthropic issues via App Attest tell me which user made a request? I want per-user limits in my app.*

It doesn't. App Attest establishes which app is calling, not which person is using it, so the access token holds no end-user identity. Per-user logic, including the limits you describe, has to be handled in your app. The tokens that the beta Claude for Foundation Models Swift package obtains through `.appAttest` are narrow in other ways as well. Each is scoped to your workspace and expires after 1 hour, with the package requesting new ones as needed. The only operations a token permits are sending messages and counting tokens.